**Are Cowork and Research included on Claude's Free plan, or only on the company plans?**

Neither guess is right. Cowork and Research in Claude are not available on the Free plan, but you don't need a Team or Enterprise account to use them. Both require a paid plan, and five plans qualify: Pro, Max, Ultra, Team, and Enterprise. Someone on Pro can therefore use Cowork in the Claude desktop app and use Research as well. On Free, you can still take the Claude 101 course on Claude Academy, which covers both features, but trying them hands-on takes one of those paid plans.